# Design note: where state lives in a support bot built on message threads

**Context.** The bot uses message threads, a beta feature of the Anthropic Python SDK. A thread comes from `client.beta.messages.thread(...)`, takes the same arguments as `create()`, and stays silent until its first turn. The conversation is held on the server, which means that a request includes just the new messages.

**Decision 1: one thread and one set of objects per user.** The SDK keeps the objects it is given without copying them. If two users' threads shared a list or dictionary, an edit made for one could reach later requests of the other, and that includes automatic resumes. Each user session therefore builds its own thread from fresh objects.

**Decision 2: credentials and MCP servers are set on the thread or runner.** The bot uses a tool runner, the helper that runs the tool loop, and it may resume stopped replies by hand. Per-call settings suit neither case, since a tool runner sends tool results without the arguments of an earlier call. With `thread.tool_runner()`, MCP servers go on the thread, and the runner's request options are passed again every time it is called.

**Decision 3: remaining per-call values are supplied again at known points.** A small wrapper remembers any value given to a single call and passes it again in these situations:

- after any call that failed
- after a stream that ended early
- when the bot passes a resumption token
- when the bot disables `resumption`